A requirements and design spec can come out of a single working session with Claude when the session begins from a brief statement of the desired outcome, the reason for it, and the constraints that apply. That statement lives in a short file kept under version control. Claude Academy's AI-native SDLC playbook (SDLC means software development lifecycle) calls this file intent.md.